# Case Study: A Voice Assistant's First Call After Each Deploy

A hotel's voice assistant runs on Claude Opus 5.6 through the Claude API's Python SDK, with a long system prompt behind a `cache_control` breakpoint. After each deploy, the first caller waits while the cold cache is written.

Pre-warming pays a cache-write charge early in exchange for lower time to first token on the next real request. It is justified only when three conditions hold together, and here they do:

- A person notices the first-request latency, as in chat, voice or interactive use, unlike background jobs.
- The shared prefix is large enough for a cold write to be noticeably slow.
- A moment exists before traffic, such as post-deploy, app startup, worker boot or the start of a scheduled window.

The team adds this call to the post-deploy step:

```python
client.messages.create(
    model="claude-opus-5-6",
    max_tokens=0,
    thinking={"type": "adaptive"},
    output_config={"effort": "high"},
    system=[{
        "type": "text",
        "text": SYSTEM_PROMPT,
        "cache_control": {"type": "ephemeral"},
    }],
    messages=[{"role": "user", "content": "warmup"}],
)
```

With `max_tokens=0`, the API runs prefill, writes the cache at the breakpoint and returns immediately. The reply carries `content: []`, `stop_reason: "max_tokens"` and a populated `usage` block. No output tokens are billed, though `cache_creation_input_tokens` incurs the normal cache-write charge.

The `thinking` and `effort` values are examples and must equal whatever live calls send. The marker is on the system prompt because that is the last block shared with real calls. It must not go on `"warmup"`, and top-level automatic caching is also wrong because it would key the cache to that placeholder. Any non-whitespace string can replace `"warmup"`, which is read in prefill and never answered.